A cold cache is a side effect of switching models after a Claude refusal. When application code resends a request that returned `stop_reason: "refusal"`, the retry writes the prompt to the second model's cache, and that write has a cost. Fallback credit is the way to avoid paying it: redeem the credit on models that return a token. The option applies only to those models.